**Four help-desk tickets about Claude Tag in Slack, with replies**

An internal platform team manages Claude in Slack through the Claude Tag API (beta, Claude Enterprise organizations only). Three tickets concern `reply_mode`, the object that sets how Claude takes part in a channel.

**Ticket 1: "Claude should stay quiet in #announcements unless we call it."**
We stored `{"type": "mention_only"}`, shown as **Only when @-mentioned** in claude.ai. Claude now replies when a person @-mentions it. It can still reply unmentioned in a thread that it is already part of, and in a code channel it answers a person's messages with no mention.

**Ticket 2: "Claude used to chime in on #deploys and seems to have stopped reading."**
The channel uses `automatic` (**Respond automatically**), where Claude reads along and replies when it can help but can stop reading a quiet or busy channel on its own. `always_awake` (**Always awake**) acts the same way without stopping on its own. It might not be available in a given channel.

**Ticket 3: "Each question in #ask-data should get its own conversation."**
`{"type": "thread"}` fits. Its claude.ai name is **Start a thread session for every top-level message**: Claude starts a session in a thread under each new top-level message from a workspace member. Some messages start no session, and the mode might not be available to the organization.

**Ticket 4: "Our code channel didn't pick up its parent's model."**
That is expected. A code channel is started from another channel, its parent, and takes only instructions and the environment from it. Even that holds only while the parent is a public channel in the same workspace, when it forms a level between the code channel and the workspace.